After a month-long pilot with the Windows `ssh` program, Carmen, the IT lead at an architecture practice, wants to return to the earlier setup. She assumes that one setting will put each PC back exactly as it was.

The setting restores the client but not the files. In Claude Desktop, setting `sshTransport` to `builtin` makes SSH remote sessions use the built-in client for every host. It undoes nothing that was written while the OpenSSH client was in use. Three things stay:

* saved passwords
* new entries in the user's `known_hosts` file
* tightened access lists on key files

Carmen notes these in her rollback plan as items that will remain on the pilot PCs. She also checks `sshClientPath`: if it starts with `%LOCALAPPDATA%\`, she removes it, or SSH connections fail under `builtin`.